**Q: Checking my reading of the math-olympiad Sonnet settings: one verifier can object and the proof still goes through, but two objections sink it. Correct?**

Yes, that's right. The math-olympiad skill, a Claude Code plugin in anthropics/claude-plugins-official that verifies competition proofs adversarially, sets the Sonnet tier's vote budget at 5 verifiers in `model_tier_defaults.md`. A proof needs 4 confirms to pass, and 2 refutes are enough to reject it. The file's rationale is brief: "4-of-5 tolerates one flake. 2 dissents is signal." A single flaky vote is therefore absorbed, because the other four verifiers can still confirm, whereas a second dissent is treated as real evidence against the proof. The Haiku tier, by comparison, requires 3 refutes out of 7 verifiers.